An internal gateway at a game publisher attaches `fast-mode-2026-02-01` to every Messages API call that asks for quicker output, because nobody remembers which models need it. A new engineer is cleaning up the code and wants a precise rule.

That string is a beta header, a request header that gives access to experimental features before they join the standard API. It belongs to fast mode, which `speed: "fast"` enables for up to 2.5x higher output tokens per second. The header is required for one combination: Messages API requests to Claude Opus 5, where fast mode is in research preview. Claude Fable 5.2, Claude Mythos 5.2, Claude Opus 5.6 and Claude Opus 5.5 need no header on platforms that offer fast mode for them.

This Python request to Claude Opus 5.5 on the Claude API carries none:

```python
client = anthropic.Anthropic()

response = client.messages.create(
    model="claude-opus-5-5",
    max_tokens=1024,
    speed="fast",
    messages=[{"role": "user", "content": "Hello"}],
)
```